**Two shortcuts I'm tempted by: tell me what breaks.** Shortcut one is hardcoding a token in the Anthropic Terraform provider block. Shortcut two is exporting a permanent organization admin credential on the build machine that every team shares.

Each shortcut exposes the secret in a different way. Anything written in the `provider "anthropic"` block is copied into Terraform plan files, so a hardcoded key or token ends up in those files too. On the shared machine, the environment is the leak: provisioners, external data sources, and other providers in the same configuration can all read credentials from it. Keep keys and tokens out of the provider block, and keep long-lived organization admin credentials off shared runners. For Claude API automation, use Workload Identity Federation, in which a job trades its identity token for an access token.